**Picking a model for a new Claude API project. Which ones won't let me begin the assistant's reply myself, and what do I do there?**

The technique is called prefilling: you write the opening of the `Assistant` turn and Claude carries on from it. It is not supported on Claude 4.6 and later models or on Claude Mythos Preview.

On those models you have two ways to control the output format. One is structured outputs, the feature for JSON that follows a schema, provided your model supports it. The other is to write the formatting instructions into the system prompt, for example:

```text
Answer only in this format:
<verdict>approve or reject</verdict>
<reason>One sentence.</reason>
```